**Cloud KMS Data Access audit logs and CMEK**

Cloud KMS Data Access audit logs let Cloud Logging record Anthropic's use of a customer's key. They are off by default. Turning them on is a Google Cloud prerequisite for customer-managed encryption keys (CMEK) with Google Cloud KMS on Claude Platform, Claude Enterprise, and Claude Models on Google Cloud (Anthropic managed). Both log types, Data Read and Data Write, need to be on.